**Q: I keep hearing I should give Claude a "feedback loop" when it writes code. What does that mean in practice, and whose job is it?**

In Claude Academy's AI-native SDLC playbook, a feedback loop means that Claude always has a way to verify its own work. The check can be a test suite, a build, or a screenshot diff. The session runs that check, sees what failed, and fixes its own mistakes before an engineer looks at the result.

Setting it up falls to the engineer who runs the session. If you are the person handing Claude the task, you are also the person who makes sure it has tests to run, a build to execute, or a screenshot to compare.